**Need a snippet: upload a PDF to Claude that's good for 24 hours, then confirm the expiry took. Python.**

Pass `expires_in_seconds=86400` to the Files API upload and read `expires_at` from the returned object:

```python
import anthropic
from pathlib import Path

client = anthropic.Anthropic()

temporary = client.files.upload(
    file=Path("report.pdf"),
    expires_in_seconds=86400,
)
print(temporary.expires_at)
```

The file expires 86,400 seconds after the upload, and the printed value is its expiry time. Use `client.files` with no beta header, which needs SDK 0.124.0 or later. Called that way, it always returns `expires_at`, with `None` for a file that has no expiry. Requests that send `files-api-2025-04-14` get the field back only when an expiry is set. The expiry can't be changed later, messages that reference an expired file fail, and expiry isn't a guaranteed-deletion control.